**Question: Does client-side fallback in the Claude SDK happen within the original API call, or does it send more traffic?**

It sends more traffic. With client-side fallback, each retry on another model is another request to the Claude API. The feature is also in beta.

Its appeal is convenience for SDK users: you make one setting on the client to handle refusals, which are responses where a safety classifier declined the request. Pick it if you use the SDK and want that single setting.

For a retry that stays inside one request, look at server-side fallback, which is in beta too and lets you name only permitted models. A refused request counts against your rate limits whether or not it's billed.